**Q: DSAR responses in the policy-monitor sweep. What's it looking for?**

It is looking for data that is collected but not disclosed. A DSAR is a data subject access request, and responses to these are one of the output types that the policy-monitor skill scans in sweep mode, along with impact assessments, DPA (data processing agreement) reviews and triage results. From each response, the sweep extracts any new data categories that weren't in previous DSAR responses, plus any systems added to the systems list. It then flags data categories that are collected but not stated in the privacy policy. The skill ships in the privacy-legal plugin of Anthropic's claude-for-legal GitHub repository.